**Code review: the per-message effort support check**

The pull request adds a Python helper that decides whether the app may send a per-message effort change, meaning a beta Messages API `system` message that sets `output_config.effort` mid-conversation. The platform labels and model names are the app's own strings.

```python
def can_change_effort(platform, model):
    if platform in ("foundry", "aws", "managed-agents"):
        return model in CLAUDE_API_MODELS
```

**Comment 1: split Foundry.** Microsoft Foundry has two hosting options. The one hosted on Anthropic matches the Claude API's ten models. The one hosted on Azure lists only Claude Haiku 5.5, Sonnet 5.5, Sonnet 5.6, Opus 5 and Opus 5.5, so this helper would wrongly approve Claude Opus 5.6 or any Fable or Mythos model there.

**Comment 2: `aws` is too broad.** Claude Platform on AWS supports eight models in beta: Claude Fable 5.2, Fable 5.1, Opus 5.6, Opus 5.5, Opus 5, Sonnet 5.6, Sonnet 5.5 and Haiku 5.5. Claude Mythos 5.2 and Mythos 5.1 are absent from it. Amazon Bedrock and Amazon Bedrock (`bedrock-runtime`) each need their own entries as well.

**Comment 3: remove Managed Agents.** The helper should always return false for it, because Managed Agents does not offer per-message effort. A session gets its effort level through an override of the agent's model settings.

**Comment 4: the test fixture.** For a test that expects true on every supporting platform, use Claude Opus 5.5. No other model appears on all the lists across the Claude API, Google Cloud, Microsoft Foundry, Amazon Bedrock and Claude Platform on AWS.